**Scanning nearly 1 MB of skill text in Claude Desktop**

For Claude Desktop's skill scanning to take just under 1 MB of text, whether as a single file or several, the `inferenceModels` configuration must include Claude Opus 5.5 or Claude Sonnet 5.5. An entry with `supports1m` set to `false` does not qualify, and a model configured under a different name requires `behavesAs`. This capacity arrived on 2026-12-04 in v18.35363.2, as a change to the managed configuration key `skillScanningEnabled`.